**New to this: I'm building a TypeScript app that talks to a local MCP server and to Claude. Is one npm package enough?**

You need two. The client-side MCP helpers in the Anthropic TypeScript SDK convert between Model Context Protocol (MCP) types and Claude API types, and they are used alongside the TypeScript MCP SDK. Install the Anthropic SDK, `@anthropic-ai/sdk`, and the MCP SDK, `@modelcontextprotocol/sdk`, in one command:

```bash
npm install @anthropic-ai/sdk @modelcontextprotocol/sdk
```

This setup suits your case, since the helpers are the recommended route for local servers, MCP prompts, MCP resources, or more control over the connection.